A restaurant booking agent asks Claude to check table availability through a tool. To keep history tidy, the developer rebuilds Claude's turn by hand, copying only the tool call before sending the result.

With thinking on, this drops something that the Claude API needs. Thinking blocks, the entries in `content` that hold Claude's reasoning, are required when returning tool results: every thinking block of the turn in progress must be sent back. The method is to add the response's `content` to `messages` as a single assistant message, unchanged:

```python
# content: the response's full content list
messages.append({"role": "assistant", "content": content})
```

The tool result follows that message. Copying the whole list preserves the order of the blocks and their signatures, and it also keeps any `redacted_thinking` blocks that a hand-written copy could miss.